Can a given setting of a self-hosted Claude Managed Agents server come from the environment? For single sign-on it cannot: `auth.issuers` and `auth.refuse_server_api_key` are file-only and belong in the YAML settings file. For the secret manager, all `secret_store` keys have a matching variable. To derive one, uppercase the key, turn each dot into a double underscore, and put `CMA_` in front. The Vault URL key `secret_store.address` gives `CMA_SECRET_STORE__ADDRESS`, the key `secret_store.kubernetes.role` gives `CMA_SECRET_STORE__KUBERNETES__ROLE`, and `secret_store.approle.secret_id_file` gives `CMA_SECRET_STORE__APPROLE__SECRET_ID_FILE`.